Some platforms give you Anthropic SDK spans for Messages API requests with any Claude model, yet have no Managed Agents entry in their OpenTelemetry tracing support. An application on such a platform can view its message requests in an observability platform, nested in its own traces, but should not count on SDK tracing of Managed Agents there. Microsoft Foundry is one of these platforms.